A data engineer named Tomasz is halfway through connecting Claude Code to his team's Google Cloud project. He picked 3rd-party platform and then Google Vertex AI at the login prompt, and now the wizard asks how he authenticates to Google Cloud. He isn't sure which sign-in it means.

For Claude Models on Google Cloud (Google managed), he chooses Application Default Credentials from `gcloud`. These are the Google Cloud credentials that Claude Code uses when it calls Claude, and he created them earlier with:

```bash
gcloud auth application-default login
```

They are separate from the gcloud CLI's own login, which comes from `gcloud auth login` or `gcloud init`. After selecting that option, Tomasz enters his Google Cloud project ID and a region, such as `global`. The label Google Vertex AI in this wizard stands for Google Cloud's Agent Platform.